**Remote Control in Claude Code worked yesterday and today I get `session expired for trusted-device check`. Why, and is logging in again the only way out?**

The message means your sign-in is more than 18 hours old. It belongs to the Trusted Devices check for Remote Control, the feature that lets you continue a local Claude Code session from a phone, tablet, or browser.

Logging in again is one of two options. You can run `/login` in Claude Code. Alternatively, when claude.ai or the Claude mobile app prompts you, confirm with Face ID, Touch ID, Windows Hello, or a passkey. Either route resolves `session expired for trusted-device check`.